**Q: Which theme does a session get from Theme examples in a linked worktree, a submodule, or a repo where my project is a subfolder?**

With Anthropic's Theme examples plugin for the Claude Code desktop window, a session in a linked git worktree takes the theme of its project, and a theme applied or cleared there is the project's. A session started inside a submodule keeps a theme of its own folder. The subfolder case has an exception: where the project is a folder below the top of its repository and the session starts at the top of the worktree, the session takes the theme of the repository's top folder. A theme applied in that session is saved for the top folder as well.